**I'm curious how the MCP Registry decides which release of my server counts as the latest. Does the most recent upload simply win?**

Not always; it depends on the format of the version string. At publish time the MCP Registry (in preview) tries to parse the `version` from your `server.json` as a semantic version, a string such as `1.0.0`, so that it can sort it. If the parse succeeds, the version is marked "latest" only when that is appropriate, so a freshly published semantic version does not get the mark automatically. If the parse fails, as it would for a non-semantic string like `2025-06-18`, the version is always marked "latest".